**Trying Claude Code channels before connecting a real platform**

Before wiring up Telegram, Discord, or iMessage, you can watch a two-way channel work entirely on your own machine. A chat page on localhost sends your typed message into the open Claude Code session, then displays Claude's reply in the same browser page. The demo itself asks for no credentials and relies on no outside service. This officially supported demo is called fakechat, and like the other Claude Code channels (MCP servers that push events to a running session) it belongs to the research preview.